Everything a small robotics shop does with Claude runs through its cloud provider, and nobody there has ever set up an organization with Anthropic. The firmware developer who now needs the shop's Google Cloud project verified suspects that he must buy a Claude plan first.

He can start without one. Cloud accounts are linked in Anthropic's Verification Portal at https://portal.anthropic.com, and a company that has no Anthropic organization creates a free account there and selects **Company or organization**.

From that point, the usual linking steps follow. He opens https://portal.anthropic.com/linked-accounts, clicks **Link account**, selects his cloud, and enters the project ID, not the project number. A project owner then runs the setup that the portal shows.

This route is for companies with no Anthropic organization at all. A company that has one signs in and links from the appropriate organization, which the customer can't change later without Anthropic's help.